The `policy-monitor` skill in Anthropic's privacy-legal plugin (claude-for-legal repository) has two modes, and only one depends on saved files. Sweep mode scans the configured outputs folder for signs that the privacy policy lags practice. The skill does not enforce that outputs are saved, so if a team is not saving its PIAs (privacy impact assessments) to that folder, the sweep will not find them. Direct-query mode, in which the user describes a proposed practice, works without saved outputs:

```
/privacy-legal:policy-monitor "We want to start using behavioral data to personalize onboarding emails"
```